An IT administrator at a nonprofit, Hye-jin, likes the idea of checking what colleagues share through Claude before it reaches everyone. Her worry is practical: she pictures approval requests arriving from many directions and getting lost.

Anthropic's changelog entry on publishing to the organization's library addresses this directly: "Under Requires review, requests go to one queue." The library is where members publish skills and plugins they built so that everyone in the organization can find and use them. Requires review is one of three publishing settings, alongside Open and Off, and owners choose among them in admin settings on claude.ai. If the nonprofit's owners select Requires review, the requests to publish skills or plugins collect in that single queue. New versions of already published items go through the same setting.